**Half of my Claude batch must be done by now. Can I grab the finished answers while the rest keep running?**

No, you have to wait for the batch as a whole. With the Message Batches API, each request is handled independently, but results become accessible only at one of two moments: when all messages in the batch have completed, or after 24 hours, whichever comes first.

The way to find out is polling, which means checking the batch's status repeatedly until processing has ended and then retrieving the results. Most batches complete within 1 hour, so the wait is usually far shorter than the 24-hour limit.